**`generate_summaries` in the Claude Cookbook RAG guide**

`generate_summaries(input_file, output_file)` is a Python function in the Claude Cookbook retrieval augmented generation (RAG) guide of July 2, 2024. It loops over the document chunks in `input_file` and makes one Claude API call per chunk, using `claude-haiku-5-5` with `max_tokens=1024`. The response text, taken with the `get_text` helper and stripped of surrounding whitespace, becomes that chunk's summary.

```python
response = client.messages.create(
    model="claude-haiku-5-5",
    max_tokens=1024,
    messages=[{"role": "user", "content": prompt}],
)
summary = get_text(response).strip()
```